**Comparison: what the customer reads and what the owner hears**

Anthropic's Small Business plugin has a proposal-builder skill whose gotchas file, a list of costly failure modes, treats the customer's proposal and Claude's chat message to the business owner as two separate things. The owner needs the honest read, and the customer needs the proposal.

| | Proposal (customer) | Chat message (owner) |
|---|---|---|
| Content on risk | Assumptions | What actually worries Claude |
| Tone | Neutral, customer-appropriate | Blunt |
| Result of mixing the two | The customer is alarmed | The risk is hidden from the owner |

The file's example of the mistake is softening a risk into the proposal's assumptions section and saying nothing to the owner directly.

The opposite mistake also exists. A pricing assumption that the owner knows about but the customer never saw gives no protection, and it becomes the owner's problem once it proves wrong. Pricing a job on ladder access, mentioning that to the owner and leaving it out of the document is the bad pattern. The good pattern puts the assumption in customer-visible text and names the consequence:

```
This price assumes roof access by the existing ladder. If a crane or lift is
required, add USD 1,800.
```

Written this way, what would have been a dispute becomes a pre-agreed change order.

Exclusions belong on the customer's side as well. The file calls for an explicit "not included" section listing what a reasonable customer might assume is covered and isn't. It claims that scope disputes are the single largest source of lost margin in service businesses and that each one begins with something nobody wrote down. In its example, a proposal has only a scope section, and the customer wrongly assumes that ductwork is included.